# Split transactions and false duplicates in month-end close

Anthropic's small-business plugin, published in the GitHub repository anthropics/knowledge-work-plugins, includes a skill called month-end-prep. The skill carries a gotchas reference file listing common mistakes and edge cases in month-end close. Every entry has the same parts: the pattern, the reason it matters, and a Bad / Good example.

The first entry concerns split transactions. A split is a single purchase divided across several general ledger (GL) categories. According to the reference, a QuickBooks export shows such a purchase as multiple rows with the same vendor and the same date but different amounts. The rows can look like duplicates, yet they share one transaction id, called `TxnID` in QuickBooks. Splits of the same transaction are never duplicates, and flagging them sends the business owner on a wild goose chase.

The Bad example reads: "Flagged as duplicate: Office Depot USD 47.50 on March 12 and Office Depot USD 62.50 on March 12 — same vendor, same date." Both rows carry the same `TxnID`. They are the two parts of one USD 110 purchase, divided between "Office Supplies" and "Equipment."

To prevent the mistake, the skill tells Claude to group rows by the ledger's transaction id before flagging any duplicates, and then to compare only transactions whose IDs are distinct.

Xero represents a split differently. There, the reference says, a split is one document whose `line_item_cardinality` is above 1. The matching rule for a Xero ledger is to compare documents, never lines.